If your PostgreSQL database doesn't store passwords as SCRAM, the connection string for a self-hosted Claude Managed Agents server on Kubernetes omits `require_auth`:

```yaml
database:
  url: host=10.20.0.5 port=5432 user=cma_server dbname=cma_server sslmode=require
```

With SCRAM, the string ends in `require_auth=scram-sha-256`. A new install also sets `image.registry` to the registry you pushed to, `earlierNames` to `false`, and an `environments` entry with `name: default` and `namespace: cma`. All of these belong in `cma-server-values.yaml`.